**Q: My Wi-Fi is flaky. If I send a message in a Claude Desktop Code session while the SSH host is reconnecting, is it gone?**

No. Claude Desktop v1.37937.0, dated 2026-08-25, changed SSH sessions in Code so that a message sent during a reconnect is delivered once the host is back. The release made three related improvements for unstable links:

- An upload of Claude Code to the host became able to ride out a brief network pause.
- Idle sessions stopped showing a false "Lost connection" card.
- A reconnect stopped reporting lost output, except when the output truly could not be recovered.

So on v1.37937.0 or later, a lost-output notice after a reconnect means the output really was unrecoverable.